**Three stop reasons that never signal finished workflow work**

`requires_action`, `budget_reached` and `retries_exhausted` can each accompany a `session.status_idle` in a Claude Managed Agents (beta) session that uses dynamic workflow runs. None of them indicates whether the agent has read a run's ending notice, the off-stream notice that the server sends after `workflow_run.status_ended`. Since finishing depends on the agent having read that notice, a client cannot report the work as done on any of the three, even when its count of open runs is zero.